A parent organization on Claude Enterprise may want to read a Plugin from one of its child organizations rather than from the organization where the key was made. That takes a key created for all of the parent's linked organizations, with the `read:org_audit` scope or, while the Compliance API is enabled, the `read:compliance_org_data` scope. The child is given by UUID or by its ID prefixed `org_`, passed in the `organization_id` query parameter of the Plugins API endpoint `GET /v1/organizations/plugins/{plugin_id}`.